A stack built from more than the standard Compose file needs extra setup before its post-full-disk restart in self-hosted Claude Managed Agents on Docker Compose. Listing only the additional files isn't enough: the base `docker-compose.yml`, and `docker-compose.override.yml` if you have one, go in the list too. The variable that holds the list is `COMPOSE_FILE`, as in `export COMPOSE_FILE=docker-compose.yml:docker-compose.egress.yml`. For a stack whose project name is custom, also export that name as `COMPOSE_PROJECT_NAME`.